A Console Admin API key (`sk-ant-admin...`) is one of the credentials for the Claude Admin API, but its reach is only partial when a script turns to the organization's audit and activity data. That data is retrieved through the Compliance API. Before building on it, compare the key types to see which one the integration needs, since the Console Admin API key covers some of that API and not all of it.